Within 50-60 characters for a title tag and within 150-160 characters for a meta description: those are the length checks applied to a site's homepage, top landing pages and recent blog posts. A title must also exist, be unique and carry the target keyword, while a description must exist, be compelling and contain a call to action. These criteria come from the on-page audit step of `/seo-audit`, a skill in the Marketing plugin of Anthropic's anthropics/knowledge-work-plugins repository.